# Troubleshooting the MCP Apps Quickstart Dice Server

These entries cover the JavaScript quickstart that adds an MCP App (interactive UI rendered inside a Claude conversation) to the `roll_dice` tool in `server.mjs`, verified with `@modelcontextprotocol/ext-apps@1.7.5`.

**A typo may have slipped into the edits.** Run `node --check server.mjs`. A file that parses produces no output at all.

**The server exits with "failed to listen on 3000".** The app made by `createMcpExpressApp()` binds to `127.0.0.1` on the `PORT` environment variable, or 3000 when it is unset. Express 5 passes a taken port to the `app.listen` callback as `err` rather than throwing, and the quickstart logs it and exits. Free the port or set `PORT` to another one.

**The UI's client script never loads.** The HTML imports the browser client, `App`, from a CDN, which avoids a bundler:

```js
import { App } from "https://unpkg.com/@modelcontextprotocol/ext-apps@1.7.5/dist/src/app-with-deps.js";
const app = new App({ name: "Dice View", version: "1.0.0" });
```

The host's sandboxed frame runs only inline or same-origin scripts by default, so this import is blocked unless the resource's content entry allows the origin:

```js
_meta: { ui: { csp: { resourceDomains: ['https://unpkg.com'] } } },
```

In production, host the client script on your own origin or bundle it into the HTML, and keep only that origin in `resourceDomains`.

**The `ext-apps` package was upgraded.** The version in the `unpkg.com` URL has to equal the installed version, so edit the URL whenever the package changes. `npm ls --depth=0` shows what is installed.

**The first roll is missed.** Check the order of statements in the UI script. `app.ontoolinput` and `app.ontoolresult` must be assigned before `await app.connect()`, the handshake with the host, or the earliest tool-input and tool-result notifications can go unhandled.